Claude for Nonprofits, Anthropic's offering for nonprofit organizations, has eligibility rules for its nonprofit pricing. The pricing is open to registered 501(c)(3) organizations and to their international equivalents. It is also open to K-12 schools, and this applies to both public and private K-12 schools.